Tomás runs product for an online language school and wants text from his teachers' Zoom lessons. Reading about Zoom's offerings, he keeps being sent toward different products and is unsure where the transcription service fits among them.

According to the Scribe skill in the Zoom plugin for Claude, Zoom Scribe sits under Zoom `AI Services`. The skill warns that related Zoom products may point users elsewhere:

- RTMS, for live meeting streams.
- Meeting SDK Linux bots, for visible in-meeting capture.
- AI Companion / REST APIs, for summaries and transcripts that Zoom itself generates.

The skill also mentions blog or marketing material that frames Scribe inside broader speech/insights workflows, and it calls all of this product positioning drift. Scribe itself is the file/storage transcription service, so it matches Tomás's case if his lessons are saved recordings.